A firm ceiling on what one Claude API request can generate must leave room for both Claude's thinking and its written reply, since the two share the allowance. Setting the ceiling too tight truncates the reply. The ceiling also does not span a whole tool loop: a loop of five requests has five separate limits. The request parameter that sets it is `max_tokens`.